A repository that was renamed, one kept in a GitLab subgroup, and one that depends on Git LFS each run into a limit of self-hosted Claude Managed Agents. The server refuses the redirect for the renamed one, a subgroup doesn't fit a URL that has a single owner and a single repository name, and LFS isn't supported. Neither is SSH. For authentication, the Git host has to take the token as an HTTP Basic password, paired with the username `x-access-token`.